**The reply is missing its conclusion**

Mei, a research assistant, scripts questions about figures in journal papers. Her code keeps only the last piece of each response from the Claude API, and some saved replies are fragments without the number she asked for.

A message's `content` is a list of blocks, each with a `type` such as `text` or `tool_use`. Long answers can arrive in several text blocks, and the answer is not always in the last one. For that reason the Claude Cookbook zoom-tool recipe, written with the Python SDK, joins all of them:

```python
answer = "\n".join(block.text for block in final.content if block.type == "text")
```

Here `final` is the last message of the run, which the recipe gets from `runner.until_done()` on the beta `tool_runner`. The filter skips blocks that are not text. The recipe also tests `answer.strip()` afterward, since an empty result means that the run ended without a text answer.